**How to set up the Claude Cookbook cost optimization notebook (Python SDK)**

A full run of the Claude Cookbook notebook "Cost Optimization on the Claude API" uses about $40 in API credits, so execute cells live only when you want to experiment with the inputs.

1. Create a `.env` file in the notebook's directory containing `ANTHROPIC_API_KEY=your-anthropic-api-key`.
2. Install the dependencies, which include Anthropic's Python SDK:

```python
%pip install --upgrade anthropic matplotlib pillow python-dotenv
```

3. Load the key and create a client:

```python
import anthropic
from dotenv import load_dotenv

load_dotenv()
client = anthropic.Anthropic()
```

4. Define the prices in dollars per million tokens. These values are a hardcoded snapshot of list prices from the notebook's publication on August 9, 2026, and they can change when new models ship or introductory pricing ends.

```python
PRICING = {
    "claude-fable-5": {"in": 10.00, "out": 50.00},
    "claude-opus-5": {"in": 5.00, "out": 25.00},
    "claude-sonnet-5": {"in": 2.00, "out": 10.00},
    "claude-haiku-4-5": {"in": 1.00, "out": 5.00},
}
MODEL = "claude-opus-5"
```

5. Measure cost on every turn. Claude API responses include a `usage` block that counts `input_tokens`, `output_tokens`, `cache_creation_input_tokens` and `cache_read_input_tokens`. Each count becomes dollars when you multiply it by its per-million price and divide by 1,000,000.

6. Establish a starting point before changing anything: make the use case work on a capable model, build an eval, and record a baseline. The notebook defaults to `claude-opus-5`, but your workload may call for a different intelligence ceiling. The baseline eval helps you decide which model to start from.